COBOL modernization, as Anthropic defines it, is the process of updating legacy COBOL applications while preserving the decades of business logic embedded in them. The update can take four forms: rehosting the application on new infrastructure, refactoring the code, rewriting it in a modern language like Java, or replacing the system entirely. Historically the barrier to this work has been cost, and the most expensive step is understanding what the existing code does.